**Why does the Claude Cookbook chief of staff notebook pick Opus for plan mode, and why is its prompt stuffed with company details?**

The notebook, written for the Python Claude Agent SDK, sets `MODEL = "claude-opus-5-5"` because Claude Opus 5.5 excels at complex planning tasks, and planning is the whole job under `permission_mode="plan"`, where the agent drafts a plan without executing it.

The details are there because Opus 5.5 prefers explicit information. The prompt spells out the context of TechStart Inc, a 50-person B2B SaaS startup: an engineering team of 25, a monthly burn rate of about $500K, 20 months of runway, and senior engineer compensation of $180K-$220K plus equity. It closes with this instruction: "Use the company context provided above - do NOT ask clarifying questions".